The header below is required by the study-plan skill of Anthropic's claude-for-legal Law Student plugin, which takes it verbatim from the `## Outputs` part of the plugin config:

```
STUDY NOTES — NOT LEGAL ADVICE
```

It must be the first line of every in-chat plan summary and of any human-readable companion file, such as `study-plan.md`. The skill says not to omit, rephrase or relocate it. The one place it does not go is inside the YAML plan, because that is a data file.